Sailors using a coastal trip planner wanted answers based on live tide tables, so its developer set out in June 2024 to let Claude call the app's own tide-lookup function. An older tutorial she was following insisted on an extra opt-in header, and she couldn't tell whether her requests would work without it.

What she was building relied on tool use, and the tutorial described its beta period. Anthropic took tool use out of beta on May 30, 2024, and from that date no beta header was required. The change covered the Claude API, Amazon Bedrock, and Vertex AI.

She could skip the tutorial's header step and send her tool use requests without any beta header. That held whether the trip planner reached Claude through the Claude API directly, through Amazon Bedrock, or through Vertex AI.